**Locking channel settings against member changes in Claude Tag**

An admin may want Slack channel members to see how Claude Tag (Claude in Slack, Team and Enterprise plans) is set up without being able to alter it. Members can normally add plugins, view routines, and view, but never edit, connections and allowed domains on the channel's Configure page. One setting removes all member editing there, even the How Claude participates choice, while a channel manager assigned to the channel can still change that choice, the channel instructions and the default model. That setting is Channel member edits, set to Block.